**Will the API reject my conversation if I abandon a running async tool call?**

*I use async tools on the Claude Messages API. My worker got killed while a build call was marked running. If I resend that conversation tomorrow, do I get an error?*

A call left running is allowed: the Messages API never requires an async tool call to end. The trouble shows up in Claude's view of the conversation. An async call is one you answered with a `tool_result` whose `status` is `"running"`, and the API reads a call's state only from `messages`. After a user cancellation or a process shutdown, the latest result for that call still reads `running` when you resend. Claude might then wait on an outcome that nothing will deliver. End the call with a `failed` result unless you can still supply its real outcome.